**My understanding is that plugin-dev's pattern for checking a build looks at the produced files too, and not only the exit code. Have I got that right?**

You have. The output validation pattern in the plugin-dev plugin's command-development reference for Claude Code runs the plugin's build script from `${CLAUDE_PLUGIN_ROOT}` (the plugin directory) and then makes three checks: the exit code with `echo $?`, the existence of the output directory with `test -d dist`, and the file count with `find dist -type f | wc -l`. The command ends by reporting build status and any validation failures.

```markdown
---
description: Build and validate output
allowed-tools: Bash(*)
---

Build: !`bash ${CLAUDE_PLUGIN_ROOT}/scripts/build.sh`

Validate output:
- Exit code: !`echo $?`
- Output exists: !`test -d dist && echo "✓" || echo "✗"`
- File count: !`find dist -type f | wc -l`

Report build status and any validation failures.
```